**Mailbox operations available to email agent listeners**

A listener in the Claude Agent SDK email agent demo can archive, star, unstar, or change the read status of a message given its `emailId`, using `archiveEmail`, `starEmail`, `unstarEmail`, `markAsRead` and `markAsUnread`. Labels need a second argument, as these TypeScript signatures show:

```typescript
addLabel: (emailId: string, label: string) => Promise<void>;
removeLabel: (emailId: string, label: string) => Promise<void>;
```

Listeners also have `callAgent` and `notify`. Under an undated proposal for persistent UI state, they would gain exactly one more member, `uiState`, and lose none. All of these sit on the interface `ListenerContext`.